**Q: I came across RainFocus in the Claude marketplace and had never heard of it. Is it a tool for small team meetups, like a shared calendar?**

No, it is pitched at a much larger scale. RainFocus's listing in the Claude marketplace describes RainFocus as "the enterprise platform for event marketing and management," and says it powers large-scale conferences, trade shows, and field events. That wording is the listing's own description of the product. The records that the RainFocus connector for Claude works with match that kind of event: attendees and speakers, session schedules and rooms, exhibitors and their booths, and meetings.